**MSApps Mac Agent Hygiene: an overview**

MSApps Mac Agent Hygiene is a plugin listed in the Claude marketplace. Its job is to stop a Mac that runs Claude Code agents from filling its disk. It does this with two pieces working together: a LaunchAgent (a background job that macOS runs on a schedule), set to run daily, and an MCP server.

The cleanup has two targets. The first is regenerable caches, meaning stored data that can be rebuilt after it is removed. The plugin's listing names three kinds: Xcode DerivedData, leftover plugin clones and browser-profile caches.

The second target is stale git worktrees. A worktree is an additional working directory attached to a git repository. The plugin reaps a stale worktree when it meets two conditions: it is clean, and it has already been pushed.

How the plugin carries out this work is summed up in its listing as "Plan first, apply on confirm." The plugin produces a plan of the cleanup first, and it applies that plan once the plan has been confirmed.